**Q: What exactly makes the Claude for M365 add-in treat a provisioned skill as changed? I moved a file to a new URL and nothing reloaded.**

If the entry has a `sha256`, a different `url` alone doesn't count. After a user-triggered bootstrap call on a third-party deployment, the add-in loads the `skills` array again if an entry might have changed:

| Entry | Counts as changed when |
| - | - |
| With `sha256` | `sha256`, `name`, or `description` differs |
| Inline `content`, no `sha256` | `content`, `name`, or `description` differs |
| `url`, no `sha256` | Always, since the add-in can't tell whether the file changed |

An added, removed, or reordered entry counts too, as does one that failed to load last time. For entries past the 200-skill limit, only a change in their number counts.